A company bound by an unfavorable AI vendor agreement, whose vendor refuses to renegotiate mid-term, regains leverage when the contract comes up for renewal. Preparing for that means recording the gaps immediately and telling procurement that the renewal should not close until an AI addendum addresses them. Claude receives these instructions from `vendor-ai-review`, the vendor terms review skill in Anthropic's claude-for-legal GitHub repository.